Two things come first for a platform engineer who wants agents to reach private MCP servers and already operates a Kubernetes cluster. One is access: MCP tunnels on Claude Platform, which route traffic to such servers, are in research preview, so the engineer must request access at https://claude.com/form/mcp-tunnels. The other is a way to get the tunnel stack, the in-network software that dials in with the tunnel token, onto the cluster. Anthropic provides that as a Helm chart.